Whether a Claude Managed Agents deployment runs on a timetable or only by hand can be read from one field of the object that the beta endpoint `POST /v1/deployments` returns. A manual-only deployment shows null there. A scheduled one shows an object of type `"cron"` containing the cron `expression`, an IANA `timezone` identifier like "UTC" or "America/Los_Angeles", and computed timestamps for past and upcoming runs. That field is `schedule`, and its presence is what enables scheduled execution.